Organization roles in Claude Enterprise number five: `user`, `managed`, `owner`, `membership_admin` and `primary_owner`. The Admin API returns any of them on reads but assigns only the first two, either when creating an invite or when updating a member's role. The remaining three are administrative. They are given out in claude.ai organization settings, and a member who holds one cannot be modified or removed through the API.